**When catching the 400 error isn't enough**

An error handler alone misses one way that resent thinking goes wrong. On Claude Fable 5.1, Claude Opus 5.5, Claude Sonnet 5.5, and Claude Haiku 5.5, blocks whose preceding content was edited can pass through to the model and raise nothing. Code in this position needs both a handler for the 400 response and monitoring for failing thinking that got through. The double duty falls on Claude API integrations that rewrite history instead of only appending to it and that don't set `prefix_mismatch_behavior`.